A travel app asks Claude about the weather in two cities, sending its `tools` array along with the user message. Claude may reply with two `tool_use` blocks and `stop_reason: "tool_use"`. The app runs the tool for both blocks and then sends the original messages, the assistant's response and a user message carrying the `tool_result` blocks. It checks the new response against the same condition:

```text
while stop_reason == "tool_use": run the tools and continue the conversation
```

This pattern is the canonical client tool loop of the Claude API.